**Q: How do I zip a custom Claude skill for upload?**

First make the folder's name match the skill's name. Then create a ZIP file of that folder, so that the skill folder is the root of the archive. For a skill folder called my-skill, the correct layout is:

```
my-skill.zip
  my-skill/
    skill.md
    resources/
```

Two layouts are wrong. One puts skill.md and the other files directly in the ZIP root with no folder around them. The other buries the skill folder inside a subfolder instead of keeping it at the root. Here skill.md is the required core file with the skill's name, description and instructions. Using the uploaded skill in Claude requires code execution to be enabled.